**Proving months later that the log only grew**

To show that the Access Transparency transparency log (beta) still contains what it held on a past date, you need the signed checkpoint from that date in storage under your control. No evidence you can keep is stronger. Archive one regularly, such as each day. A later check demands a consistency proof running from the archived tree size to the checkpoint now served, and it fails if the proof does not get there. In `axt-verify`, `--save FILE` records the verified checkpoint verbatim and `--from FILE` feeds it back in.